A youth soccer coach keeps a practice schedule that she built with Claude as an artifact, and she wishes it could sit on her laptop like any other program, with something to click and a window to itself.

Anthropic's Claude changelog announced a way to do this on November 24, 2026. The entry, titled "Install Claude artifacts as apps," said that installing a Claude artifact as a desktop app was rolling out in beta. It covers both Mac and Windows, so the coach can use it on either kind of computer. Each artifact installed this way gets its own icon and its own window.

She would work in Claude Desktop, open the schedule artifact's menu and select "Install as app."